**Handoff sheet: the server operator and the identity team**

Workload authorization grants let a self-hosted Claude Managed Agents server ask an OAuth authorization server for an agent's access token, for use with the MCP servers that it protects. Setup usually involves two teams.

**The operator prepares**

- The agent identity settings, which include the signing key.
- Entries for the MCP hosts in `mcp.allowed_hostnames`.
- The list `agent_identity.wag.authorization_servers`, which has no environment variable and lives in the settings file. While it is missing, new vault credentials of type `wag` aren't accepted, and calls that use a stored one fail.

**The identity team supplies**

- *The issuer URL*, copied exactly from the authorization server's metadata. It goes in the required field `issuer`.
- *The protected MCP servers*, as URL prefixes for the required field `urls`. Scheme, host and port must be the same as in the MCP server's URL, and paths match by whole segments. A prefix that has no path covers all paths.
- *A client ID*, for `client_id`, if the authorization server needs a registered client. No client secret changes hands, because the agent identity signing key authenticates the client.

**Both teams decide on `allowed_step_up_scopes`**

An MCP server can answer with an `insufficient_scope` error to request values beyond the credential's scope. This field, which has no default, lists the values that it can request. If the authorization server allows it, every MCP server under the entry can add a listed value to any agent's token, and no person approves the addition.

```yaml
agent_identity:
  wag:
    authorization_servers:
      - issuer: https://login.example.com
        urls:
          - https://tools.example.com/calendar
        client_id: agent-server
```

This excerpt shows only the list. Its prefix covers `https://tools.example.com/calendar/mcp`, but not `https://tools.example.com/calendar-admin`.